`client.getWebinarClient()` gives a webinar host, and only the host, control over attendee roles in the Zoom Meeting SDK for Web, according to the Zoom plugin's webinars reference. Promoting an attendee to panelist allows video and audio, and demoting returns the person to attendee. A separate pair of calls grants and revokes a temporary unmute.

```javascript
const webinarClient = client.getWebinarClient();

await webinarClient.promoteAttendee(userId);
await webinarClient.demoteAttendee(userId);

await webinarClient.allowAttendeeTalk(userId);
await webinarClient.disallowAttendeeTalk(userId);
```